A tools developer has three MCP servers configured in Claude Code and is debugging one of them, which he named `tickets`. The logging command he attached to the `Elicitation` event fires for all three servers and clutters his notes.

He needs a matcher, the field that narrows when a Claude Code hook (an automatic shell command) fires. For both `Elicitation` and `ElicitationResult`, the matcher filters on MCP server name, using the names of the servers you configured. It takes the server's name, not a tool name:

```json
{
  "hooks": {
    "Elicitation": [
      {
        "matcher": "tickets",
        "hooks": [
          { "type": "command", "command": "date >> ~/tickets-elicitations.txt" }
        ]
      }
    ]
  }
}
```

The `UserPromptExpansion` event is also filtered by names from your own setup. Its matcher filters on command name, meaning your skill or command names.